**Checks for missing mod colors in the Claude Desktop app**

A Claude Code mod is a plugin whose code can, among other things, set the colors of the Desktop app's Code tab. When those colors never appear, or appear and then vanish, there are four causes to check: an old version, a mod that didn't load, a theme that the app refused, and another `$.theme` call from a mod in the session. One setup is exempt from all four. With a third-party provider in place of a Claude account in Claude Desktop v5.11492.5 or earlier, the Code tab keeps its own colors.